**Q: I never send `thinking`. Will a fallback model still reason first when the SDK middleware hands it a refused Claude request?**

**A:** That depends on the fallback model. With the client-side refusal fallback middleware (beta), a request that omits `thinking` gets the default of the model that handles the retry. For Claude Opus 4.8, the default is no thinking, so a retry on that model answers without it.

To keep thinking through a fallback, state it on the original request:

```json
{"thinking": {"type": "adaptive"}}
```

Each retry starts from your original request, so this value carries over as long as the fallback entry leaves `thinking` out.